**I'm new to Claude Code. Sometimes I send a prompt and realize two seconds later that I asked for the wrong thing, and Claude is already off writing a long answer. Do I have to sit and wait for it to finish?**

No. Hit **Esc** once and Claude Code interrupts Claude mid-response, which lets you type again and send the corrected request. Press the key a single time, because a double press (Esc, Esc) does something else: it opens the rewind/checkpoint menu for rolling back to an earlier point in the session. Key bindings can vary a little depending on your terminal or IDE, so press `?` inside the session if Esc doesn't act as expected.